**Getting a mod's attachment decision reconsidered after a resume**

A mod's decision to rewrite or omit an attachment carries over when a Claude Code session resumes, as of release 2.1.333; Claude Code applies the earlier outcome without consulting the hook a second time. That reuse holds unless one of two things happens: a new mod hooks it, or `$.ui.invalidate('prompt.attachment')` is called. The hooks governed by this rule are the `prompt.attachment` hooks that mods register.